**Q: Do I have to run Claude's suggested memory export prompt word for word? Also, can I keep a copy of what comes out?**

You can edit it. The recommended prompt, which you run in your current AI service to list everything it remembers about you, can be customized to exclude any sensitive information before you import the results into Claude's memory. By default it asks for every entry, including personal details such as name, location, job, family, and interests, so change the wording if you want something left out. For a copy, ask that service to export your memory as a Markdown file and save it for your records. That option depends on your current service supporting file generation.